Porting a conference speaker scouting tool from direct API calls to a hosted agent, a developer hunts for the place to enable internet lookups and paste the old cap of five searches.

Web search is configured differently in the two Claude products. In Claude Managed Agents there is nothing to enable: web search is on by default in the agent toolset. It comes without `max_uses`, `citations` or `cache_control`, so the five-search cap has no place there.

The Messages API works the other way round. Claude has no web search until a `web_search` tool is added to the request's `tools`, and that entry holds the settings, including `max_uses`, domain lists and `user_location`. The original Python code looked like this:

```python
tools=[{"type": "web_search_20250305", "name": "web_search", "max_uses": 5}]
```

If a per-turn cap on searches is essential to the product, the Messages API is where `max_uses` is available.